`[NO_INSTALL_RESULT]` is an install error that Claude Desktop can show under **View details** when an SSH remote session fails during setup on the remote host, after SSH has connected. The code means that the install step printed no result. One cause is a home directory on the host that is mounted `noexec`.